**After a couple of weeks of runs, my agent's /memories folder is a mess. There are several files covering nearly the same ground. I'm using the memory tool on the Claude API. Is there a way to get the agent to tidy up after itself?**

Add an instruction about organization to your prompt. When you observe cluttered files from the memory tool (`memory_20250818`, the Claude API tool for persistent notes across sessions), try this wording:

```text
When editing your memory folder, always try to keep its content
up-to-date, coherent and organized. You can rename or delete files
that are no longer relevant. Do not create new files unless necessary.
```

It gives the agent permission to rename or delete stale files and discourages it from starting a new file without need. The purpose is to keep `/memories` from accumulating half-overlapping notes from one session to the next.